Beyond attesting, **Can manage** carries destructive abilities on claude.ai's Security posture page. A member with this custom role setting can replace comments, delete comments, and clear attestations, and the comments need not be the member's own. Clearing deserves particular care, because the attestation's comment is deleted along with it and the deletion cannot be undone. That outcome is identical whether the person clearing has **Can manage** or is an Owner.